Claude Platform on AWS, the Anthropic-operated Claude API with AWS authentication, IAM access control, and AWS Marketplace billing, does not give Claude Code exactly the feature set that it has elsewhere. Some Claude Code features are unavailable on this provider, and others work differently. This limit concerns Claude Code's own features. The models and API features themselves match the Claude API, since requests reach Anthropic's API directly.